Teams that reach Claude through Amazon, Google or Microsoft platforms can prompt the model directly with a stable feature, the Messages API. On the Amazon side, it is stable on Amazon Bedrock, Amazon Bedrock (bedrock-runtime) and Claude Platform on AWS. For Google, both the Anthropic managed and the Google managed forms of Claude Models on Google Cloud carry it as stable. Microsoft Foundry does too, as does the Claude API.